**My service runs on Google Cloud. Does that alone decide whether I use Google Cloud credentials or Workload Identity Federation for Claude?**

No. What decides it is the endpoint your service calls. Workload Identity Federation (WIF), which trades a signed JWT from your identity provider for a short-lived Anthropic access token, is set up for workloads that call the Claude API directly. A service hosted on Google Cloud that talks straight to the Claude API can use WIF, with Google Cloud acting as its identity provider. If the same service reaches Claude through a cloud platform's own endpoint, it authenticates with that platform's credentials instead. Claude Models on Google Cloud (Anthropic managed) is one such case: it uses Google Cloud credentials. Confirm which route the traffic takes before configuring any WIF resources.